Nine tools, whose names all start with `guardz_`, come with one security plugin in the Claude marketplace. Three have "search" in their names: `guardz_search_incidents`, `guardz_search_issues` and `guardz_search_tenants`. Two have "explain": `guardz_explain_incident` and `guardz_explain_issue`. Another two have "find": `guardz_find_identities` and `guardz_find_tenant`. The remaining pair is `guardz_list_devices` and `guardz_report_missing_capability`. Together they make up the tool list of Guardz, the plugin for working with clients' Guardz security data in Claude.